**Ordering a review from script output to recommendations**

A comprehensive review in a Claude Code plugin command can move through a script, an agent, a skill, a template and finally recommendations. The opening step runs the plugin's analyzer on the file given as the first argument:

```markdown
!`node ${CLAUDE_PLUGIN_ROOT}/scripts/analyze.js $1`
```

Next the code-quality-reviewer agent performs a deep review and the coding-standards skill performs a standards check. Findings are then compiled using the template `@${CLAUDE_PLUGIN_ROOT}/templates/review-report.md`, where the variable is the portable path to the plugin, before recommendations close the run. This five-phase design is `complete-review.md`, from the command-development skill of the plugin-dev plugin in anthropics/claude-plugins-official.